A wealth manager's client holds alternative investments tracked on a separate platform, and she wants upcoming capital calls in view without distorting the portfolio totals. The `/pre-meeting` template in Anthropic's Claude for Financial Advisors plugin has an "Alts held away" line for this.

It reports the number of positions, the alts platform's own total where it gave one, and upcoming capital calls with amount and due date. It notes that these are not in AUM (assets under management) or drift, and points to the `/alts-brief` skill. If the check failed, it reads "not checked — run /alts-brief if the household holds alts". When no alts platform was read, the line is omitted entirely. A platform whose holdings the document already reads, Addepar for example, is not an alts read, so its alternative positions stay under Holdings.